A developer at a small studio is adding live meetings to a virtual showroom built in Unreal and wants to know the order of operations before writing any code. The partner-built Zoom plugin for Claude, in the GitHub repository anthropics/knowledge-work-plugins, covers this in its Meeting SDK skill. Its Unreal join/start pattern lays out four steps for working with the SDK's wrapper:

1. Initialize the wrapper SDK context.
2. Authenticate with a short-lived token or signature provided by a backend.
3. Trigger join/start through the wrapper API.
4. Bind wrapper event callbacks before user-interactive meeting controls.

For the showroom, this means the context is set up first, the credential from the studio's backend is used second, and only then is the meeting joined or started. The event callbacks are in place before visitors get any meeting controls to use.